**Claude Cowork: Where It Works and What It Does**

Anthropic's Claude Cowork product guide calls Claude Cowork "the place where work gets done." The guide says the product meets work where it already lives, and it names three such places. The first is local files and folders. The second is connected cloud apps, such as Slack and Google Drive. The third is the browser, which Cowork reaches through Claude in Chrome.

Work on local files relies on a capability called local file access. Cowork reads from and writes to files on the user's machine directly. The user does not upload a file, download a result or copy material into a chat window.

The guide also describes how Claude moves between office applications. Claude can work across Excel, PowerPoint and Word, and it carries context from one to the other. As a result, an analysis and the deck that presents it happen in a single session.

Local file access is the first of six key capabilities that the guide lists for Cowork. The full list is:

1. Local file access
2. Sub-agents
3. Real deliverables
4. Long-running work
5. Scheduled tasks
6. Projects

Local file access concerns where Cowork reads and writes. Sub-agents and long-running work concern how a large task gets carried out, and real deliverables concern the form of the output. Scheduled tasks and Projects concern work that repeats or continues across sessions.